Rahul's agent loads instructions that say to run `scripts/extract.py`, then fails with a missing-file error because it looks in the current working folder. His first patch hard-coded the path for that one case.

The instructions belong to an Agent Skill, and a client resolves a skill's relative paths against its base directory. The base directory is the parent directory of `location`, the absolute path to the skill's `SKILL.md` file that every skill record holds.

With a `location` of `/home/user/.agents/skills/pdf-processing/SKILL.md`, the base directory is `/home/user/.agents/skills/pdf-processing/`, so the script resolves to `/home/user/.agents/skills/pdf-processing/scripts/extract.py`.

The client also needs the base directory to enumerate a skill's bundled resources, such as scripts, references and assets. Rahul removes his patch and adds no new field to the record, since the base directory can be derived from `location` when needed.